**Do I have to stitch together the streamed assistant messages to get the final answer from a hosted Claude Agent SDK run? That's how I handled it elsewhere.**

You don't need to. In the output of the Claude Cookbook "Hosting your agent" notebook (May 22, 2026), the `ResultMessage`, the closing message that the Python server streamed just before `event: done`, had a `result` field repeating the full text of the agent's final answer. For the request "Summarize what we have discussed so far.", answered by `claude-sonnet-4-6`, `result` held the same conversation summary that had already arrived in the `AssistantMessage`.

The `structured_output` field in that `ResultMessage` was `null`, since the reply was plain text. A client that only wants the finished answer can read `result`.